Acceptance of a request by the Claude API is not proof that the full answer will fit. Input and `max_tokens` may add up to more than the context window, and the request still goes through. Token counting lets a developer measure the conversation in advance. If generation does run up to the window's limit, it ends there, and the response reports a `stop_reason` of `model_context_window_exceeded`.